**I'm new to this. I made a Discord bot for the Claude Code channel plugin, so how does it learn that I'm allowed to talk to it?**

You pair with it. Channels are a research preview feature that pushes chat messages into a running Claude Code session, and the Discord and Telegram plugins accept direct messages only from senders on an allowlist. To get on that list, find your bot in the chat app and send it any message. It answers with a pairing code. Then run the matching command in your Claude Code session:

```
/discord:access pair <code>
```

For Telegram, the command is:

```
/telegram:access pair <code>
```

Claude Code then has your sender ID on that plugin's allowlist.